Pulling Cloud Functions logs, sending a notification over Cloud Messaging, managing a Remote Config template, following up on Crashlytics issues and administering user authentication are jobs spread across different Google Firebase services. Claude Code can take on each of them through one integration from the Claude plugin marketplace, the Firebase plugin, which lists them as key capabilities.